`with_options(open_telemetry=...)` performs no merge. In the Anthropic Python SDK the method returns a copy of the client, and whatever you pass as `open_telemetry` becomes that copy's complete OpenTelemetry option. Keys that the original client had, such as `tracer_provider` or `traces`, are not carried into a dict that omits them. Build the new value from `client.open_telemetry`.

```python
# Pitfall: this dict is now the whole option on the copy.
copy = client.with_options(open_telemetry={"conversation_id": "conv_42"})

# Correct: start from the existing option.
copy = client.with_options(
    open_telemetry={**client.open_telemetry, "conversation_id": "conv_42"}
)
```